**Design note: a detail view for Claude API federation issuers**

*Purpose.* Our internal admin tool needs a screen that shows one federation issuer. In the Claude API, a federation issuer records an external identity provider (IdP) that the organization trusts for the RFC 7523 jwt-bearer grant, so this screen answers the question of which provider a given record trusts.

*Data.* The tool calls the beta endpoint `GET /v1/organizations/federation_issuers/{federation_issuer_id}` with an OAuth access token scoped `org:admin`, since Admin API keys are not accepted. What comes back is a `BetaFederationIssuer` object, which stands for a registered external OIDC identity provider. The parser confirms that `type` equals `"federation_issuer"` before rendering anything.

*Layout.* The fields are grouped into three panels. The grouping is our own and does not mirror the JSON nesting.

| Panel | Fields |
|---|---|
| Identity | `id`, `name`, `issuer_url` |
| Tokens and polling | `jwks`, `check_jti`, `max_jwt_lifetime_seconds`, `jwks_polling_disabled_at`, `poll_status` |
| History | the timestamp and actor fields listed below |

*History panel.* Each row pairs a time with an actor ID:

- Created: `created_at` with `created_by_actor_id`
- Updated: `updated_at` with `updated_by_actor_id`
- Archived: `archived_at` with `archived_by_actor_id`

*Display rule.* Both `jwks` and `poll_status` are objects, so they render as expandable groups. Every other value is shown as the API returns it, without reformatting.